Three bug reports reach Olu on launch day for a sales team's Zoom integration. One is from staging, where the token request is rejected. A second appears after a new permission was added. The third comes from a salesperson who refused access on Zoom's consent screen and then saw a broken page.

Each has its own Zoom OAuth error, and the Zoom plugin's authentication-flows guide in Anthropic's knowledge-work-plugins repository pairs every one with a cause and a fix. The staging failure shows `invalid_client`, which means a wrong client ID or secret, so Olu verifies the credentials. The second shows `invalid_scope`: the scope, meaning the requested permission, is not approved for the app, so he checks the app's scopes in Marketplace. The third is `access_denied`, returned when the user denied permission, and the guide says to handle it gracefully in the UI.